Using Claude's web fetch tool involves a party outside Claude Platform: the publisher of the website being fetched. The tool retrieves webpages and PDF documents from URLs, and it is eligible for zero data retention (ZDR), with restrictions applying to Covered Models. Even so, a fetch can leave data behind with that third party. A publisher might retain request data, such as the fetched URL and request metadata, and whether it does so depends on the publisher's own policies.